Spotting a mistake after pressing submit is too late for someone applying to Anthropic for adjusted cyber safeguards on Claude: the answers can no longer be edited, and the application can't be withdrawn either. The time to check every answer is before submission, when review and editing are still open. That cutoff applies to applications for the Cyber Verification Program (CVP).